# Setting sources in the Claude Agent SDK

The Claude Agent SDK shares its foundation with Claude Code. An agent built with the SDK can therefore use the features that Claude Code keeps on the filesystem, including project instructions (`CLAUDE.md` and rules), skills, and hooks.

One option governs which of these files are loaded. Python calls it `setting_sources` and TypeScript calls it `settingSources`. It takes a list drawn from three values.

**`"project"`** covers configuration tied to the working directory, written `<cwd>`. The project `settings.json` and hooks come from `<cwd>/.claude/`. CLAUDE.md and `.claude/rules/*.md` come from `<cwd>` and its parent directories. Skills, commands, and subagents come from `<cwd>` and each parent up to the repository root.

**`"user"`** covers the home directory. It loads `settings.json`, CLAUDE.md, and `rules/*.md` from `~/.claude/`, and it loads skills, commands, and subagents from `~/.claude/skills/`, `~/.claude/commands/`, and `~/.claude/agents/`.

**`"local"`** covers two files. `CLAUDE.local.md` is found in `<cwd>` and its parents. `.claude/settings.local.json` is found in `<cwd>/.claude/`, and it can also load from the repository's root when `<cwd>` sits inside a git repository.

The option can be used in three ways:

- An explicit list opts in to exactly the sources it names.
- Leaving the option out is the same as `["user", "project", "local"]`. In that case `query()` reads what the Claude Code CLI reads: user, project, and local settings, CLAUDE.md files, and the skills, agents, and commands under `.claude/`.
- An empty array turns off user, project, and local settings.

The empty array is not a complete shutoff. Some inputs, such as managed policy settings and the global `~/.claude.json` config, are read even with `settingSources: []`.